While testing error handling for a publishing house's Slack administration tool, a developer sends a well-formed request with a deliberately wrong value and a leftover ID from another company's example. He expects a complaint about the wrong value and gets `404` instead.

This is how the Claude Tag API, a beta for Claude Enterprise organizations only, treats a Claude Tag Bundle ID (prefix `capp_`). When a valid Bundle ID doesn't exist or belongs to another organization, a well-formed request gets `404` even if it has other errors. To exercise the other errors, the test must use a Bundle that his organization owns.

The wider rule separates malformed from unknown. An `id` that isn't a valid identifier of its kind returns `400`. A valid one returns `404` when it can't be found for the caller, which for a channel or workspace means that it names none of the organization's.